The Claude Enterprise Analytics API's new session-counting rule, announced by Anthropic on Nov 20, 2026 for chats in Chat and Cowork unified, reaches chats gradually. Existing chats can switch later than new ones. Until a particular chat switches, it keeps the old rule, under which a chat counted as a session after moving into a Cowork cloud sandbox where Claude runs code.